**My Compliance Access Key reads pending connector requests just fine, so I planned to auto-approve some with it. Will that work?**

It won't. A Compliance Access Key is limited to the read endpoints of the Admin API's Connectors API, which it reaches with `read:compliance_org_data` while the Compliance API is on. It cannot approve a request, deny a request, set a block, or remove a block. (A block stops a connector from being requested.) All four actions require an Enterprise Admin API key that has the write scope for connector requests, so your approval step needs that credential.

The Connectors API is in beta for Claude Enterprise organizations, isn't available where HIPAA readiness is enabled, and expects `anthropic-beta: ce-connectors-2026-09-16` on every request.